# Four mistaken assumptions about Claude's computer use tool

Each assumption here concerns the `computer_toolset_20260801` toolset on the Claude Messages API, used with a supporting model such as `claude-opus-5-6`.

**"Every action has to be declared, and a beta header is required."** One entry in `tools`, `{"type": "computer_toolset_20260801"}`, provides all 17 member tools (individual actions such as `left_click` and `type`), and the request carries no beta header. What the request does need is a user prompt that involves the desktop, for example "Save a picture of a cat to my desktop." The header requirement belongs to `computer_20251124`, the only version that Claude Opus 4.7, Claude Opus 4.6, Claude Sonnet 4.6 and Claude Opus 4.5 support.

**"The API supplies the desktop."** This is a client toolset, so the environment belongs to the developer. The application takes each block's `input`, performs the action in its container or virtual machine, reports the outcome and calls the API again.

**"Several calls in one response can run at once."** A response with multiple member `tool_use` blocks is a batch action. It looks like parallel tool use, but its blocks execute sequentially in the order of `content`. A `type` that follows a `left_click` depends on the focus that the click set.

**"Any error message will do for skipped actions."** After a failure in a batch, the remaining blocks are not run, and each one gets a result with exact wording:

```json
{
  "type": "tool_result",
  "tool_use_id": "toolu_01Xf5W1sD8Q9aBcJ7kLmN2pQ",
  "toolset_name": "computer",
  "is_error": true,
  "content": "Not executed: an earlier computer action in this turn failed."
}
```

The browser use tool has a halt text of its own, so this string should not be reused there.